**Is it fine to keep Claude's connector request in the session under one fixed key, such as "pending"? And since it comes from Claude, can validation be lighter?**

Neither shortcut fits. When Claude's request (its authorization request for access to the person's account) reaches your authorization server, validate it exactly as you would any other authorization request. Then save it, together with the current time, in the browser session under a freshly generated random value. Pass that value along through your pages so that two open tabs don't get mixed up. If your server resets the session when someone logs in, move the saved request into the new session. Signing in with Claude is in beta, so these details can change.